**Decision guide: what to rely on in @quickdesign/cli and what is still planned**

Anyone building a workflow on @quickdesign/cli, the terminal tool for QuickDesign, can use its README roadmap to separate finished work from plans. The highest version that the roadmap marks complete is v0.3. The v0.4 and v1.0 entries carry no check mark.

**If you need first-time setup on a machine**, the roadmap counts this as done. The `init` bootstrap came in v0.3 and bundles three steps: doctor, skill and login. The doctor step checks for tools such as `ffmpeg`. The command does not run automatically after `npm install`, so it is run once on purpose:

```bash
npm install -g @quickdesign/cli
quickdesign init        # one-time bootstrap: doctor + skill + login
```

**If you need subtitles on a video**, `video subtitle` is also a v0.3 item, described as auto-subtitle / karaoke.

**If you sign in through Chrome**, v0.3 lists a browser-OAuth Chrome PNA fix and, running in parallel, a terminal-paste fallback. Refresh-token handling belongs to the same version.

**If your input image is a file on disk**, treat support as planned. Local-file sources, written like `--image ./foo.jpg`, are the v0.4 entry, and the intended mechanism is an automatic upload to R2. That version is not marked complete.

**If you want to install with Homebrew**, a Homebrew tap is on the roadmap for v1.0, which is likewise unmarked. The README says the `quickdesign` binary ships via npm.

**If plugins or telemetry matter to you**, both are v1.0 plans as well, and the roadmap describes the telemetry as opt-in.